A Claude Tag identity belongs to the channel, so by default anyone in that channel can tag Claude. Admins can scope each channel's profile to the least-privileged member. On Enterprise plans, role-based access control (RBAC) lets admins decide which members can invoke Claude at all, which means a channel governs both what the agent can reach and who can ask. Admins can also disable Claude Tag in specific channels.